Diego, a consultant who works across several client accounts, has his Claude agent running sessions without trouble, yet his server never hears that they finished. No error appears anywhere.

The setup guide for the Linear × Claude Managed Agents quickstart names a likely cause: Anthropic webhooks are workspace-scoped. An endpoint registered in the Console receives events only for sessions in that same workspace. If Diego's Anthropic credentials belong to workspace A and he registered the endpoint in workspace B, he gets "zero deliveries, silently".

To fix it, he opens the Console's Webhooks page and looks at the workspace picker. It must match the Workspace column on his API key or, if he authenticated with the `ant` CLI, the workspace that `ant auth login` signed him into. With both on the same workspace, his endpoint can receive events for his sessions.